**Could someone show me the whole config file for pointing Claude Code at Claude for Government, and say what I'm allowed to drop?**

Here is the `managed-settings.json` for the Claude Code command-line tool (early access in Claude for Government, version 2.1.336 or later):

```json
{
  "forceLoginMethod": "gateway",
  "forceLoginGatewayUrl": "https://<claude-for-government-host>/gateway-api",
  "env": {
    "CLAUDE_CODE_DISABLE_NONESSENTIAL_TRAFFIC": "1",
    "DISABLE_TELEMETRY": "1",
    "DISABLE_ERROR_REPORTING": "1",
    "CLAUDE_CODE_DISABLE_OFFICIAL_MARKETPLACE_AUTOINSTALL": "1",
    "ANTHROPIC_CUSTOM_HEADERS": "",
    "CLAUDE_CODE_EXTRA_BODY": "",
    "CLAUDE_CODE_EXTRA_METADATA": "",
    "NODE_TLS_REJECT_UNAUTHORIZED": "1",
    "NODE_EXTRA_CA_CERTS": ""
  },
  "parentSettingsBehavior": "merge"
}
```

Keep `forceLoginMethod`, `forceLoginGatewayUrl`, and `env`, all of which are required, along with every variable inside `env`, including the empty ones. `parentSettingsBehavior` is for devices that also run Claude Desktop. Replace `<claude-for-government-host>` with the domain you use to access Claude for Government, or ask your Anthropic representative for the address if your agency has a hostname of its own. Set `NODE_EXTRA_CA_CERTS` to a certificate authority bundle path only if your devices need one.